An external auditor tells a controller that a rebuilt figure for quarter-end will not do: he wants the balances the system actually collected around that date.

TRES Finance has two ways to look back. Asset Balances with Time Capsule enabled reconstructs balances at a past date. The Asset Balances - Archives report (`ARCHIVED_BALANCES`) instead uses actual commit snapshots. The catalog in the tres-report-advisor skill of the TRES Finance plugin for Claude Code calls Archives the best choice when the exact collected data is needed rather than a reconstruction, for example as audit evidence that requires commit-based snapshots, or for balance trend analysis across all commit dates.

The controller should check one condition first: Archives requires a commit to have been completed at or near the target date. Without one, the reconstruction route is the one that does not depend on a commit.